A developer inherits an old Model Context Protocol (MCP) client that bundles several requests into one message. It was written against revision `2025-03-26`, and she is puzzled that the technique is missing from revision `2025-06-18`.

The technique is JSON-RPC batching. MCP added it in revision `2025-03-26` and removed it in `2025-06-18`, a single release later, with no deprecation period. To move the client to `2025-06-18`, she has to stop relying on batching.

The episode was one of the ad hoc retirements that motivated SEP-2596, the MCP feature lifecycle and deprecation policy created on 2026-04-17. That policy introduced three feature states (Active, Deprecated, Removed) and a minimum window between deprecation and removal, so that implementers have a predictable timeline for migrations. SEP-2596 is preserved as a historical record, and the current MCP specification and its changelog are authoritative for what her client must do.